A marathon organizer's developer stores each Slack channel's Claude configuration in a database table, where an empty cell means "nothing to say". Her exporter turns every empty cell into `None`, and Claude begins answering in a volunteer channel where it had been off.

The exporter confused two different requests. The Claude Tag API, a beta for Claude Enterprise organizations, manages the settings that decide whether and how Claude works in Slack. A setting omitted from an update keeps its value. A setting sent as `null` (`None` in Python) is cleared, so the channel or workspace inherits it again.

Clearing can widen where Claude answers. Removing a stored `false` can turn Claude on, and removing a `restrict` guest policy can let Claude reply while a Slack guest is in the channel. She drops empty cells from the `settings` dictionary and sends `None` only where inheritance is the goal.